Lena administers Windows servers and uses Claude Code on a Windows machine with Git for Windows installed. Signed in with her claude.ai account, she saw Claude Code run both PowerShell and Bash commands. Her company then moved sessions to Amazon Bedrock, and only Bash remained.

What she lost is Claude Code's PowerShell tool, which runs shell commands through PowerShell. With Git for Windows installed, it is available alongside Bash, but its default depends on the account. For claude.ai and Console accounts it is on by default. In Amazon Bedrock, Google Cloud's Agent Platform, and Microsoft Foundry sessions it has to be enabled:

```text
CLAUDE_CODE_USE_POWERSHELL_TOOL=1
```

The same variable works in reverse. A colleague who wants Bash only sets `CLAUDE_CODE_USE_POWERSHELL_TOOL` to `0`, which turns the PowerShell tool off.